Clinical Documentation Improvement and Audit is one of the example use cases for the ICD-10 connector in Claude, the integration that gives Claude access to the 2026 ICD-10-CM diagnosis codes and ICD-10-PCS procedure codes. In this scenario, Clinical Documentation Improvement (CDI) specialists and auditors review two things: how specific the documentation is, and whether the chosen codes are appropriate. Sample requests ask Claude for the hierarchy of breast cancer diagnosis codes, for diabetes codes with retinopathy complications, for the codes in category E08, and for gastrointestinal resection procedures grouped by body system.